Before shipping a new history-trimming routine, the maintainer of a chess-coaching tool wants to replay stored game discussions in bulk on `claude-opus-5-6` and see exactly which ones the routine damaged. Quietly completed results would hide the damage.

The Message Batches API can make those items fail visibly. A thinking block fails the prefix check when something before it changed after Claude produced it, or when a thinking block between others was left out or moved. An item that sets `prefix_mismatch_behavior` to `"error"` resolves as `errored` when one of its blocks fails that check:

```json
{
  "params": {
    "thinking": {
      "type": "adaptive",
      "block_binding": {
        "prefix_mismatch_behavior": "error"
      }
    }
  }
}
```

The setting's beta header is `anthropic-beta: thinking-binding-controls-2026-08-01`. Leaving the setting unset wouldn't serve this test, because an unset batch item never gets the 400 error. Its invalid blocks are dropped or, on some models, can be let through.